**Which kinds of files are a real prompt injection concern for Claude in PowerPoint, and has anyone shown it happening or is it theoretical?**

A prompt injection is a hidden instruction that tries to trick Claude into taking actions you did not intend. For Claude for PowerPoint, the concern is external files such as downloaded templates, vendor files, collaborative documents, and data imports, any of which can carry one.

The risk has been demonstrated. Testing has identified scenarios in which the add-in can be manipulated to extract sensitive information, modify critical data, or perform destructive actions if it is allowed to act without verification. Use the add-in only with trusted files, and when it asks you to confirm a risky operation, review the request carefully before approving it.